**Q: `ConfigChange` hook in the TypeScript Agent SDK: how do I distinguish project settings from user settings? Parse the path?**

Read `source` instead. On `ConfigChangeHookInput` (`hook_event_name: "ConfigChange"`), `source` is required and takes one of five values: `"user_settings"`, `"project_settings"`, `"local_settings"`, `"policy_settings"` or `"skills"`. The `file_path` string is optional, so logic built on parsing it fails whenever the field is absent. Note that `"skills"` belongs to the union and lacks the `_settings` suffix that the other four share, which matters if you match on string patterns.

```typescript
function describe(input: ConfigChangeHookInput): string {
  const where = input.file_path ?? "no path given";
  return `${input.source}: ${where}`;
}
```